**New to Claude Managed Agents. After creating sessions from TypeScript, what methods do I have for seeing them all and getting rid of the ones I'm finished with?**

The TypeScript SDK has three housekeeping methods on `client.beta.sessions`, in its beta namespace. `list()` lists your sessions, `delete(sessionId)` deletes one, and `archive(sessionId)` archives one. Deleting and archiving are separate calls, and each takes the session ID as its argument:

```typescript
// List sessions
const sessions = await client.beta.sessions.list();

// Delete a session
await client.beta.sessions.delete("sesn_011CZxAbc123Def456");

// Archive a session
await client.beta.sessions.archive("sesn_011CZxAbc123Def456");
```

To inspect a session before acting on it, `client.beta.sessions.retrieve(sessionId)` returns its details, including `status` and `usage`.